`session_thread` is the `type` of each thread that the Claude Managed Agents (beta) server creates for a dynamic workflow run, the same type that other child threads have. A thread is a context-isolated event stream, and the server adds these as the workflow needs them. Listing, reading and streaming work as for any child thread. Sending input to one or interrupting it by its ID does not. Ask the agent to stop the run when you want its threads stopped.